**Worked example: from a meeting transcript to reviewed posts with Buffer and Claude**

This example follows a marketer who has connected the Buffer social media plugin from the Claude Marketplace and wants to get content out of a planning meeting.

First, the marketer asks Claude which channels are in the Buffer account. The plugin's tools for account and channel information are `get_account`, `get_channel` and `list_channels`.

Next comes the transcript, with a request to turn it into a post for each channel. Meeting transcripts are one of the inputs that Claude can work from through Buffer, alongside notes, docs and blog posts.

Some points raised in the meeting are not ready to be posts yet, so the marketer asks Claude to save them to the Ideas board in Buffer. Saved ideas can be turned into posts later, whenever the marketer is ready. The plugin's idea tools are `create_idea`, `list_ideas` and `list_idea_groups`. Reusable templates and tags are also available for keeping the content organized.

For the finished posts, the marketer could have Claude add them to the Buffer queue, set a specific time or publish right away. Because scheduled posts publish automatically and the marketer wants to read these first, the request is to save them as drafts. They stay unpublished until the marketer approves them in Buffer.